**Brand materials marked for a second look**

Detailed guidance from an author with little organizational authority is one of three cases singled out during brand discovery, described as high specificity but low authority. Another is outdated, superseded content in the STALE category that may still be referenced by teams. The remaining case is material carrying conflicting information. Tribe AI's Brand Voice plugin for Claude Cowork groups these under the triage decision Flag for Review in its discover-brand skill, alongside its separate criteria for inclusion in deep fetch and for exclusion.